Not every navigation request to a custom driver for Claude's beta browser toolset is a web address. The words `"back"`, `"forward"`, and `"reload"` come through the same field, and the driver has to handle them. A real URL that passes your URL policy arrives in Claude's original spelling, possibly without a scheme, so the SDK example's backend (your browser wrapper) prepends `https://` just as the example policy does. That field is `input.url`, read by the `navigate` member, shown here in Python.

```python
page = self.backend.goto(input.url, input.tab_id)
return BetaBrowserNavigateResult(
    url=page.url, status=page.status, title=page.title
)
```